The logs of a genealogy research assistant surprise its developer. A user asked where a great-grandmother was born, and Claude fired off several searches at once under different spellings of the surname, then opened four scanned-record transcripts together. She suspects a bug in her tool loop, since her prompt never asked for this.

Her loop is fine. Claude's latest models issue independent tool calls in parallel with no prompting. During research they run multiple speculative searches, and they read several files at once to build context faster. When given a shell, they also run bash commands in parallel, and that can even bottleneck system performance. The machine behind her tools is therefore the thing to watch. The behavior is steerable, so a prompt can push it toward more parallel calls or toward sequential ones.